# How to Plan the Approvals for an MCP Transport Change

A change to a Model Context Protocol (MCP) transport passes through several decision makers. These steps map them out for a proposal in the Transports Working Group (WG).

1. **Get onto the group's agenda.** WG Leads decide meeting logistics, scheduling, and proposal prioritization autonomously. They also triage and close in-scope SEPs, the proposals that go to Core Maintainers, on their own authority, but for that decision they must document a rationale.

2. **Confirm that the work fits the current scope.** Expanding the group's scope requires Core Maintainer approval, so the WG cannot take on new territory by itself.

3. **Build agreement on the design.** Technical design within scope is settled by WG consensus, and it is not among the decisions that Leads make alone.

4. **Identify the approval path for the specification.** An additive spec change needs WG consensus and then Core Maintainer approval. A breaking or fundamental change needs both of those plus wider review.

5. **Involve the SDK WG.** Official MCP SDKs implement transport changes, so the two groups coordinate on feasibility, reference implementations, and rollout sequencing.

6. **Hand test scenarios to the right owners.** The Transports WG contributes transport scenarios and requirements to the Conformance Testing project. That project's maintainers own the conformance suite, and the Transports WG does not.

Becoming a WG Member follows a separate route: approval comes from WG Member sponsors.